At the Scale stage, according to Anthropic's Founder's Playbook for AI-native startups, a company faces greater pressure and greater skepticism from outside parties because the stakes are higher. The guide names public investors, analysts, regulators, enterprise procurement teams and acquirers. Both product and organization have to withstand their scrutiny, which covers the capabilities of what was built and also the governance, compliance posture, financial controls and strategic narrative that surround it.